The head of a data team at a retail chain is asked to approve a tool that lets store managers question company analytics from Claude. She has two concerns. Could a manager see more than they see today? Could a careless request damage a dashboard her team spent weeks building?

The Sisense MCP listing speaks to both. Sisense MCP is the connector that links Claude to an organization's Sisense analytics. According to the listing, every request runs as the signed-in Sisense user, and existing permissions and data security apply unchanged. A manager's reach through Claude is therefore the reach their Sisense account already has.

On the second concern, the connector never creates, edits or deletes dashboards, widgets, models or data. One side effect is stated, though: running a Pulse on demand sends its notifications if it fires.